**We sanitize Claude responses down to known block types before storing them. Is it fine to strip the `compaction` one?**

It isn't. Under threshold compaction (beta) on the Claude Messages API, the `compaction` block carries the summary that replaces older context, and you must send it back on later requests to continue with the shortened prompt. The easiest approach skips filtering and appends all of `response.content` as the assistant message. The follow-up call includes the `compact-2026-01-12` beta and the `compact_20260112` edit again, as in this Python example:

```python
messages.append({"role": "assistant", "content": response.content})
messages.append({"role": "user", "content": "Next, write the unit tests"})

response = client.beta.messages.create(
    betas=["compact-2026-01-12"],
    model="claude-opus-5-6",
    max_tokens=16000,
    messages=messages,
    context_management={"edits": [{"type": "compact_20260112"}]},
)
```